**Does `/ip-legal:portfolio` show me everything coming due over the next year?**

No, the window is 90 days. Running `/ip-legal:portfolio` in the `ip-legal` plugin, from Anthropic's claude-for-legal repository, outputs the registrations that have a renewal, affidavit or maintenance deadline within the next 90 days, and it groups them by urgency.

```
/ip-legal:portfolio
```

Behind the command is the portfolio skill, which maintains three things: a register of your registrations, their renewal deadlines, and a status dashboard. Together these cover what is due, what has been filed and what needs action.